**`MessageAccumulator` (Anthropic Java SDK)**

`com.anthropic.helpers.MessageAccumulator` is a helper in the Anthropic Java SDK that records Claude API streaming events as they are processed. From them it builds a `Message` similar to the one that the non-streaming API would have returned. `MessageAccumulator.create()` makes an instance, `accumulate(event)` takes each event, and `message()` returns the result after the stream has been consumed. Here `client` is an `AnthropicClient` and `createParams` is a `MessageCreateParams`.

```java
MessageAccumulator messageAccumulator = MessageAccumulator.create();

try (StreamResponse<RawMessageStreamEvent> streamResponse =
         client.messages().createStreaming(createParams)) {
    streamResponse.stream().forEach(event -> messageAccumulator.accumulate(event));
}

Message message = messageAccumulator.message();
```